# Finding out what changed between Claude Code versions

Fatima looks after developer tooling for a small agency. After an update, one engineer says Claude Code behaves differently around permissions, and she wants to find which version introduced the change without leaving her terminal session.

The `/changelog` command in Claude Code lets her browse and search the release notes for each version. She types it at the start of a message:

```
/changelog
```

From there she can browse the notes version by version or search them for the word she cares about. The alias `/release-notes` runs the same command, so either name works.

The command requires Claude Code v2.1.345 or later. Engineers at the agency who are on an earlier version need to update before they can browse and search the notes this way.